**Q: I clicked "Allow once" so Claude could use a site in Claude Desktop's Browser pane, and it asked again on the next page. How long does each option last?**

That's expected, because **Allow once** covers a page rather than a whole site. The permission card in the Code tab shows up to two of these options:

- **Allow once** approves the page Claude is on, or is opening, in a Browser pane tab. It ends when the tab reloads or loads another page.
- **Allow for this session** approves the site in the current session for up to 24 hours. Quitting the app or archiving the session ends it sooner.
- **Always allow** stores the site's approval on your device until you revoke it in Settings.